No header changes are needed when SDK code for Claude Managed Agents starts using outcomes, the rubric-graded goals set with a `user.define_outcome` event. Calls such as `client.beta.sessions.create` and `client.beta.sessions.events.send` fall under `client.beta.sessions.*`, and the SDK applies the beta header to all of those calls on its own. The value that it sets is `managed-agents-2026-04-01`, and outcomes require no second one.